When someone needs a longer final report that draws on many sources and cites them properly, the Claude feature to use is research. An analysis of multiple scientific papers is one task where it applies, in combination with extended thinking, which is Claude's capability for complex reasoning. Web search is aimed at a different need: straightforward, factual queries such as recent news headlines.